An integrator at a real-estate firm connects her Model Context Protocol (MCP) client to three third-party servers and asks each for updates on long jobs. One sends a steady stream, one sends two updates with no end figure, and one stays silent until it answers. She is about to file bug reports against the last two.

All three are behaving within MCP specification version 2026-07-28. A server that receives a request with a `progressToken`, the identifier a client adds to ask for updates, is not obliged to report progress. It MAY choose not to send any progress notifications, MAY send them at whatever frequency it deems appropriate, and MAY omit the `total` value if it is unknown. Her client therefore has to cope with silence, irregular timing and a missing `total`, for example by showing a plain count when there is nothing to compute a percentage from.